A person who finds a vulnerability in the Model Context Protocol (MCP) project has to keep it out of every public channel, with no exception. That rules out raising it in an open Discord conversation among contributors. The report instead follows the MCP Security Policy and goes through the channel designated for vulnerabilities, which is security advisories.